A freelance web developer learns best by watching software run. Written descriptions of AI coding agents leave her unsure what one actually looks like at work, and she would rather see GitHub's assistant in action with outside integrations attached.

She can find that in "Building the future of AI coding with MCP in VS Code and Claude", an on-demand webinar on claude.com. It includes a live demo of GitHub Copilot's agent mode powered by Claude, shown together with MCP integrations. The demo sits inside a technical deep dive on how VS Code's full MCP implementation supports AI coding workflows with Claude, so she also gets material on building effective MCP servers. Featured speakers are Theo Chu of Anthropic and Harald Kirschner and Burke Holland of Microsoft. The webinar is available at https://claude.com/resources/webinars/future-of-ai-coding-mcp-vs-code.